On a throwaway test machine, Mei turned off Claude Code's approval prompts and trusted her short list of allowed sites to keep scripts from reaching anything else. A script contacted an unlisted server, and no prompt appeared.

She was using the `bypassPermissions` mode. Even with Bash sandboxing on, that mode lets a command connect to a host she hasn't allowed with no network prompt. It also lets an unsandboxed command run with no permission prompt, apart from actions no mode auto-approves.

Switching to `plan` mode does not necessarily restore the question: there, a command can connect to such a host if `bypassPermissions` mode is available, and otherwise she is asked. What can refuse a host before the permission mode sees it is a denied domain, the `strictAllowlist` setting, or the managed `allowManagedDomainsOnly` setting.